**Dependency list for a PHP app on both Bedrock and Vertex AI**

*We'll call Claude through Amazon Bedrock in one deployment and Google Vertex AI in another. I assume `anthropic-ai/sdk` plus Guzzle covers everything?*

It doesn't: each of those two clients in the Anthropic PHP SDK needs one more Composer package.

```bash
composer require aws/aws-sdk-php
composer require google/auth
```

The first is for `Anthropic\Bedrock\MantleClient`, the client for Bedrock's Messages-API endpoint. It reads AWS credentials from the environment, and that depends on `aws/aws-sdk-php`. The second is for `Vertex\Client`, the Google Vertex AI client, which requires `google/auth`. A codebase that serves both clouds installs both packages on top of `anthropic-ai/sdk` and `guzzlehttp/guzzle`. A project that uses only one of the two clouds adds only the matching package.